At a small film festival, Yusuf coordinates submissions. He wants to check the entry page from start to finish: open it, type in a director's details, attach a poster file, deal with the pop-up box that asks for confirmation, and keep a printable copy of the result. Can one tool let Claude handle every step?

Microsoft's Playwright MCP plugin, a browser automation server in the Claude marketplace, lists key capabilities that cover each one. Navigating to URLs opens the page. Filling forms and clicking elements take care of the director's details and the buttons. Handling file uploads covers the poster, and managing browser dialogs covers the pop-up. For a record, the plugin supports both taking screenshots and generating PDFs. It can also run custom Playwright scripts, should Yusuf have one he wants executed.